**Q: I'm a little hesitant to paste my API key into Claude. Once I save it for a Claude Science plugin, does it get attached to every web request Claude makes?**

It doesn't. When you save an API key for a site that a Claude Science plugin uses, Anthropic stores the key securely and adds it only to the requests your plugins are allowed to make to that site. Requests to other sites don't carry it.

The scope is narrower still in practice: Claude uses the saved key for code that runs in the cloud, in your own chats that aren't shared. You can replace or remove the key later in **Settings > Capabilities > Credentials**.